If a duplicate work item arrives for a session that is already live, the self-hosted Docker sandbox of the MongoDB Atlas cookbook for Claude Managed Agents does nothing with it. In the normal case, a claimed item leads to the work JSON being drained from stdin and a `--rm` container being exec'd in the foreground for that session. The inputs come from the host poller as `ANTHROPIC_WORK_ID`, `ANTHROPIC_ENVIRONMENT_ID`, `ANTHROPIC_SESSION_ID` and `ANTHROPIC_ENVIRONMENT_KEY`. This idempotent handling is implemented in `on-work.sh`.